**Which RTMS version does the zoom-rtms skill in the Zoom Plugin cover, and where does it say to begin?**

The zoom-rtms skill, part of the partner-built Zoom Plugin in the anthropics/knowledge-work-plugins repository, states that it is based on Zoom RTMS SDK v1.x and on official documentation as of 2026. RTMS stands for Zoom Realtime Media Streams. The skill suggests two starting points, depending on what you need. For the fastest path, it sends you to the SDK Quickstart at `examples/sdk-quickstart.md`. If you need full control, it directs you to the Manual WebSocket guide at `examples/manual-websocket.md` instead.